**Questions and Answers About the TRES Finance Plugin**

*What is it?*
It is TRES Finance's official plugin for Claude Code, built for blockchain accounting workflows, ledger management and transaction analysis. TRES Finance's site is tres.finance.

*Where should people look for it?*
The listing sits in anthropics/claude-plugins-community, an Anthropic repository that is now deprecated and due to be archived and then deleted. The repository's README directs people to find plugins at claude.ai/plugins.

*How is the plugin laid out?*
There are 20 skills under `skills/`. The TRES Finance MCP (Model Context Protocol) connector lives in `.mcp.json`. Metadata and userConfig are in `.claude-plugin/plugin.json`, and the marketplace listing is in `.claude-plugin/marketplace.json`.

*Two skills have "report" in their names. How do they differ?*
`tres-report-advisor` helps choose a report. For a month-end, audit, tax or reconciliation goal, it recommends the right TRES Finance report and names the tabs, columns and export API types to use. `tres-report-analyzer` examines a report already exported and uploaded as XLSX. It recognizes the report type from how the sheets are structured, runs targeted checks through `scripts/analyze_report.py`, and sums up anomalies and action items.

*Which accounting systems can transactions be synced to?*
`tres-invoice-bill-matching` syncs to a connected ERP (enterprise resource planning system), which may be Xero, QuickBooks Online or NetSuite. Before syncing, it pairs a TRES ledger transaction with an open invoice or bill (AP/AR, accounts payable and receivable) and selects the payment account from the chart of accounts. Aligning fiat values is optional.